The **Instructions** field in Claude for M365 is kept separately by each Office app, and a Microsoft 365 update on Windows can leave it empty. To be able to enter the text again, a user opens **⋮ > Settings** in every app they use and copies what appears under **Instructions** into a document. In Outlook, the text under **Writing style** should be copied too, since an update can empty that field as well.